**Q: My manager says the Verisk Underwriting Intelligence plugin for Claude is strictly an underwriters' tool, so our actuarial and product people shouldn't bother with it. Is she right?**

She is mistaken about the intended audience. The Claude marketplace listing for Verisk Underwriting Intelligence says the plugin is designed for "underwriters, actuaries, product teams, and other insurance professionals." Actuaries and product teams are named right alongside underwriters, and the last phrase extends the audience to further insurance roles. The name points to underwriting because the plugin brings select Verisk underwriting content, insights, workflows and functionality into Claude, but the people meant to use it span several jobs. One condition does apply: the plugin is for authorized customers.